**Getting the full evaluation table from the content moderation notebook**

Two samples per domain is all that gets evaluated when the notebook of Anthropic's content policy enforcement cookbook runs with its defaults. The number is kept small so that the evaluation cell stays cheap. A reader who wants the complete table from `guide.ipynb`, which sits in `capabilities/content_moderation` of the claude-cookbooks repository and covers ad creatives, product listings, and comments and reviews, has one setting to change:

```
RUN_FULL_EVAL=1
```